**Which fields come back on each role object?**

I'm defining a type for the items in `data` from the Claude API's List RBAC Roles endpoint. What's the full field list?

**Answer:** Each item is a BetaRBACRole object with six fields: `type`, `id`, `created_at`, `display_name`, `source` and `updated_at`. The `type` value is always `"rbac_role"`. An item returned by `GET /v1/organizations/rbac_roles` (beta organization API, Claude Enterprise organizations only) looks like this:

```json
{
  "id": "rbac_role_016J8xVtKpDq3Wy9ZmN2hR4s",
  "created_at": "2024-10-30T23:58:27.427722Z",
  "display_name": "Project Editor",
  "source": {
    "type": "built_in"
  },
  "type": "rbac_role",
  "updated_at": "2024-10-30T23:58:27.427722Z"
}
```

Notice that `source` is a nested object with its own `type`, separate from the role's `type`.